**Repairing a proof from the hole report alone**

Fixing a flawed competition proof starts from the reported hole, not from rereading how the solver got there. The agent doing the repair is handed two inputs, the verifier's report and the cleaned solution, and the original reasoning stays hidden. When the approach itself doesn't work, the answer is "Verdict: no confident solution" plus the surviving partial progress. Repair is capped at 3 cycles, and the revised proof faces the verifiers' vote again. Anthropic's math-olympiad skill assigns this to the reviser agent in step 6.